**Loading a Claude Code plugin without a marketplace**

No marketplace has been needed to load a plugin kept in a `.claude/skills` directory since Claude Code 2.1.157, which began loading such plugins automatically. While typing `/plugin` arguments, users of that version also got autocomplete for three things: subcommands, the names of installed plugins, and plugins from known marketplaces. To scaffold a new plugin in `.claude/skills`, the release supplied `claude plugin init <name>`.